A session, in Claude Managed Agents (beta), is a running instance of an agent within an environment. It performs a specific task and generates outputs. Launching one requires two references: the agent, which defines the model, system prompt, tools, MCP servers and skills, and the environment configuration, which sets whether work runs in a cloud sandbox or a self-hosted sandbox.